**Decision guide: common questions about Google Tag Manager by Markifact**

Google Tag Manager by Markifact is a Claude plugin made by Markifact. The cases below match a need to the relevant part of the plugin or its marketplace listing.

**You are new to the plugin, or unsure how its workflow goes.** The `getting-started` skill is meant for onboarding and workflow guidance. It explains how to use the Markifact plugin to discover marketing operations and run them, to select connections and accounts, and to work with files.

**You have a task in Google Tag Manager (GTM).** The `google-tag-manager` skill works with GTM through Markifact. Its uses include auditing a container, reviewing tags, triggers and variables, building tracking changes in a workspace, and previewing.

**You run a server container rather than a web container.** Both types are covered, according to the listing. It says that Markifact's Google Tag Manager MCP, which the plugin uses, reviews containers, creates and updates tags, triggers and variables, previews workspaces and publishes versions "for web and server containers."

**You want to know whether changes go through without you.** The listing says they do not: each change waits for the user's approval.

**You want to know whether the developer's identity has been checked.** The plugin holds the Verified developer tier in the Claude marketplace. Plugins in that tier come from developers whose identity has been verified by Anthropic.